**Who owns a session that nobody started by hand?**

*A Cowork task runs in the cloud on a schedule. I group Compliance API sessions by person, and I'm guessing these runs land under some system account.*

They land under the task's owner. A run of a Cowork cloud scheduled task appears as a remote session, meaning one returned by the remote session endpoints, with the same owner as the task. To tell which task was responsible, read `scheduled_task_id`, which identifies the task whose run started the session.

You don't need to open the transcript for this. The remote session list endpoint returns `scheduled_task_id` together with the owner, organization, status, timestamps, and `product_surface`.